A security analyst at a shipping company wants a first look at the Claude sessions run across her company's organizations, including Cowork in Claude Desktop and Claude Code. She assumes she must build a JSON payload describing what she wants before anything comes back.

No payload is needed. The Claude Compliance API's List local sessions endpoint answers a plain GET request to this address:

```
https://api.anthropic.com/v1/compliance/apps/sessions/local
```

The basic call carries no request body and no query parameters, only headers for the API version and authentication. It lists local sessions across the organizations her key may read, ordered by `created_at` descending. Every query parameter is optional. With none set, `limit` defaults to 100 results. She can add `created_at` or `updated_at` filters later, once she knows which time window matters.